**Q: My understanding is that the tax-season-organizer example takes first-quarter gross revenue and scales it up to a full year. Is that the starting figure?**

No, it starts from net profit. The quarterly estimate example in the tax-season-organizer skill (Anthropic's Small Business plugin) uses year-to-date net ordinary income, meaning gross income minus operating expenses on the QuickBooks profit and loss statement. For January 1 through March 31, 2025, that is USD 48,000 minus USD 12,500, or USD 35,500.

That first-quarter net profit is then multiplied by 4:

```
Annualized net profit:      USD 35,500 × 4 = USD 142,000  ← rough annualization
```

The example itself calls this a rough annualization, and its list of assumptions flags that income may be seasonal.